**Our Claude Sonnet 4.6 agent has `max_tokens` at 16000, and I want roughly 30000 tokens of thinking over a long run of tool calls. Must I raise `max_tokens` first?**

Not if interleaved thinking (thinking between tool calls) is active. In that case the Claude API lets `budget_tokens` exceed `max_tokens`, because the budget covers every thinking block within one assistant turn, and a turn is the whole tool-use loop. So `thinking: {"type": "enabled", "budget_tokens": 30000}` can sit beside `max_tokens: 16000`.

With manual extended thinking, interleaving requires the `interleaved-thinking-2025-05-14` beta header, which works on Claude Sonnet 4.6 but is deprecated there. Without interleaving, `budget_tokens` must be less than `max_tokens`, which leaves room for the response. In both cases the budget is a target, not a strict cap.